"We pay for it through AWS, so AWS is the only one processing the prompts, right?" A developer drafting the vendor overview for a furniture-assembly chatbot had written that about Claude Platform on AWS, and it is wrong. Anthropic operates Claude Platform on AWS and is the data processor for inference inputs and outputs. AWS supplies authentication (SigV4 or API key), IAM-based access control and AWS Marketplace billing, and it processes billing and identity metadata.

For the sentence to be true, the chatbot has to run on Claude in Amazon Bedrock (`bedrock-mantle`), which AWS operates and which serves the Messages API at `/anthropic/v1/messages`. That is the choice when AWS must be the sole data processor. Features there follow the Amazon Bedrock release schedule, while Claude Platform on AWS typically gets them the same day as the Claude API. The data retention requirement for Covered Models applies on both platforms.